`/ip-clause-review`, a skill in Anthropic's claude-for-legal repository, sets an order of preference for redline edits. Replace a word before a phrase ("twelve (12)" → "twenty-four (24)") and a phrase before a sentence ("paid by the Buyer" → "paid and payable by the Buyer"). Restructure a subclause, for example by adding "(a)" and "(b)" to split a compound condition, before replacing the sentence. Replace a sentence before the clause. A whole clause is replaced only when surgical edits would be harder to read than a fresh draft, and the transmittal should then say so.